A hackathon organizer gave each team an agent with its own sandbox on a Kubernetes cluster, using the `cma-sandboxes` Helm chart for Claude Managed Agents (beta). The event is over, and the teardown script has one line for the chart: `helm uninstall`.

Run alone, that command is unsafe. It removes the chart's network policies but doesn't remove the sessions' sandboxes, which go on running without the policies that had restricted them.

Two steps must come before it. The organizer stops the dispatcher, the chart component that polls the work queue and gives each session a pod, and deletes the sandboxes. The exact order is laid out in the Removal section of the chart's install guide in the `anthropics/anthropic-cli` GitHub repository, and the teardown script should follow that order.